A small-business lender is reviewing a loan request from a company in a trade she has never financed. Before deciding, she wants to know how businesses in that line of work usually perform financially and how risky the field is, and she would like to ask these questions in Claude.

IBISWorld fits this need. It is listed in the Claude marketplace on claude.com as a plugin, an add-on that can be added to Claude. The listing describes what it offers as "Financials, risk data and analysis on 50,000 industries". Those three kinds of material match her questions about performance and risk. To get it, she opens the listing at https://claude.com/marketplace/plugins/ibisworld and selects "Add to Claude", a link that opens in a new tab.